A translation agency's assistant saves client glossaries between jobs. Its handler returns each file as a bare block of text, and the developer wants to match the layout Anthropic recommends.

For a file, the `view` command of the Claude memory tool should return a header and then numbered lines:

```text
Here's the content of /memories/glossary.txt with line numbers:
     1	invoice = factura
     2	receipt = recibo
```

Numbering is 1-indexed. Each number takes up 6 characters, right-aligned and padded with spaces, and a tab separates it from the line's content. In Python, `f"{n:>6}\t{line}"` produces that shape.

There is also a ceiling. A file with more than 999,999 lines should yield the error `"File {path} exceeds maximum line limit of 999,999 lines."` These strings are recommended wording that the application can change if required.